**Q: I always assumed Claude Code skips a managed sandbox setting if the value is wrong. Now it won't start on some of our machines. Could a typo in the managed settings cause that?**

It could. The Claude Code 2.1.345 release notes (December 10, 2026) listed a breaking change, in effect since version 2.1.283: managed `sandbox` settings that hold an invalid value are no longer ignored. A bad value can restrict commands or stop startup. To look for the culprit, run:

```
claude doctor
```

It lists most such values, though not necessarily all of them, so if it reports nothing and the problem remains, review the managed `sandbox` values yourself.